**Dot product or cosine similarity: when the choice makes no difference**

Choosing between dot product and cosine similarity is unnecessary when the embedding vectors being compared have been normalized to length 1, since the two calculations are then equivalent. A developer measuring how similar two such vectors are can use whichever is at hand. Embeddings from Voyage AI have this property, according to a reference answer in the evaluation set of the Claude Cookbook's RAG (retrieval augmented generation) guide, published on July 2, 2024.